Two teammates at a game studio disagree. Marek set up Claude Code on his Apple silicon Mac through npm, while Inès ran the standalone installer. Marek suspects that he got a different, JavaScript-based edition that starts Node every time he runs it.

They have the same kind of program. The `@anthropic-ai/claude-code` npm package installs the same native binary as the standalone installer. npm fetches that binary through a per-platform optional dependency, a separate package for each operating system and processor, such as `@anthropic-ai/claude-code-darwin-arm64`. A postinstall step then links the binary into place.

Once installed, the `claude` binary does not itself invoke Node. The npm package still requires Node.js 18 or later, and Marek's package manager must allow optional dependencies, since that is how the binary is delivered.